A deployment script might check the current set of available Claude models, and read their details, before it goes on with its work. The Claude API exposes that information through a single request:

```
GET /v1/models
```

What comes back is a list of the available Claude models with details about them. This endpoint belongs to the Models API.